**Planning the story before the video prompts**

Three clips written as independent micro-actions have no through-line, so a multi-segment video needs its story settled before its prompts exist. The method is to write one line per segment stating that segment's beat, meaning the moment it contributes to an arc that runs open, reveal, close. Prompt drafting starts only once those lines are written. This order of work is what the QuickDesign skill asks of Claude in `narrative-arc.md`, a reference file in the anthropics/claude-plugins-community repository, where the rule is labelled "Storyline first."